Writing a custom explanation for a skipped call works for ordinary tools in the Claude API, but not in one case. If the skipped calls belong to a group of member tool calls from the computer use tool or the browser use tool returned in a single turn, the application returns the exact text that tool defines. Such a group also has to run one call at a time, in the order given, halting at the first failure. The name for this group is a batch action.